**You've debugged these before. When GitHub Actions can't federate into the Claude API, what is usually wrong on the GitHub side?**

Usually the shape of the `sub` claim. In Workload Identity Federation (WIF), the federation rule's `subject_prefix` is matched against the `sub` in GitHub's token, and the ending of `sub` changes with the trigger:

```
repo:<owner>/<repo>:ref:refs/heads/<branch>
repo:<owner>/<repo>:pull_request
repo:<owner>/<repo>:environment:<name>
```

A rule written for a branch push therefore misses a pull-request run or an environment-gated deployment. This mismatch is the most common GitHub Actions-side cause of a denied exchange. You can confirm it on the authentication history page in the Claude Console, where the attempt carries the deny reason `match_subject_prefix`. Compare the run's actual `sub` with the rule and correct the prefix for the event type you mean to trust.